`inference.headers` and `inference.model_id_overrides` are file-only settings of a self-hosted Claude Managed Agents server. Both are maps: the first pairs a header name with a value for every model call, and the second pairs a model ID with the exact ID that a `bedrock`, `vertex`, or `foundry` provider expects. Neither has a default or an environment variable. Write them in the YAML settings file, which is `compose.config.yaml` with Docker Compose and the Helm chart's `server.config` value on Kubernetes.